**Do I need to ask everyone to start fresh Slack threads after we change Claude Tag's allowed hosts?**

There's no need. A change to a domain entry, the rule in a Claude Tag Bundle that allows or blocks a host, reaches existing Slack threads as well as new ones within about a minute. The same timing deserves some planning: a new block or a narrowed methods list also lands on threads where Claude is in the middle of work. When testing a change, allow for that minute before concluding that it had no effect. Domain entries are managed through the Claude Tag API, which is in beta and available only to Claude Enterprise organizations.